After a Claude project is deleted through Anthropic's Compliance API, the response states which project was removed by giving back its ID as a string. Code that handles the result of `DELETE /v1/compliance/apps/projects/{project_id}`, the Delete project endpoint, finds that ID in the field named `claude_project_id`. This name differs from the request's path parameter, which is called `project_id`.